**Q: I found an older sample response for Zoom's `search_meetings` tool and I'm writing code to parse the results. How should I decide which field names to read?**

Go by what the server returns now, not by the sample. The zoom-mcp skill in the Zoom plugin for Claude advises that, when writing parsers, you validate the live response shape from the server rather than rely on older example field names.

In practice, call `search_meetings` on Zoom's hosted Model Context Protocol (MCP) server, inspect the real response, and check your parser against it. The skill describes two useful result families for this tool, recap-oriented results with AI summaries and linked assets, and recording-oriented results for post-meeting content retrieval.